**Am I right that Anthropic's bio-research plugin introduces itself as just a literature search tool?**

No, literature search is one of three things the introduction names. The plugin's `start` skill, which orients new users, has Claude display this welcome message as its first step:

```
Bio-Research Plugin

Your AI-powered research assistant for the life sciences. This plugin brings
together literature search, data analysis pipelines,
and scientific strategy — all in one place.
```

So the plugin describes itself as an AI-powered research assistant for the life sciences, and it lists data analysis pipelines and scientific strategy alongside literature search as the things it brings together in one place.